An engineering firm's C# service can see that its Claude agent produced simulation reports, and now it needs the actual bytes on a local drive.

For Claude Managed Agents session files, the listing goes through `client.Beta.Files.List` (with `ScopeID` and the `managed-agents-2026-04-01` beta value), while the download goes through `client.Files.Download`:

```csharp
var outDir = Directory.CreateDirectory(Path.Combine("session_files", session.ID));
var files = await client.Beta.Files.List(new() { ScopeID = session.ID, Betas = ["managed-agents-2026-04-01"] });
await foreach (var file in files.Paginate())
{
    if (file.Downloadable != true) continue;
    using var download = await client.Files.Download(file.ID);
    await using var target = File.Create(Path.Combine(outDir.FullName, file.ID));
    await (await download.ReadAsStream()).CopyToAsync(target);
}
```

The first check skips any file whose `Downloadable` isn't `true`. `ReadAsStream()` yields the content as a stream, and `CopyToAsync` writes it into the local file.